A dental-supply distributor asks its catalog-assistant vendor to erase its details while keeping the service running. The vendor's plan is to register the distributor afresh on Claude Platform and point the existing dedicated environment at the new record.

The plan fails at the second step. The record is a user profile and the environment is a workspace, and a workspace's attached user profile can't be changed. Files and other data don't move between workspaces either.

A replacement profile therefore needs its own workspace. The vendor creates the new user profile, sets up a new workspace for it, and moves the distributor's requests there. Only then does it deal with the old side: take out needed data, delete what must be erased, archive the old workspace, and delete the old profile. The order matters because archiving is irreversible and stops all requests through the workspace. If the vendor offers zero data retention (ZDR), it first checks the rules on replacing a user profile.